**Avoiding a second connection to an org-managed connector in Claude Code**

An organization-managed connector and a Claude Code plugin can end up providing the same thing through MCP (Model Context Protocol). Rather than run two connections in that case, Claude Code dropped one as of version 2.1.83 (March 25, 2026). The side that was suppressed was the plugin MCP server duplicating the org-managed connector.